`ClientOptions` and `WithOptions` handle a credential swap differently in the Anthropic C# SDK v13 (Claude API version `2026-10-21`). On `ClientOptions` that you built yourself, set the old credential to `null` first, since setting a second one throws an `ArgumentException`. In a `WithOptions` modifier, the credential you pass replaces the client's, whichever kind it was, so `AuthToken = token` needs no `ApiKey = null` beside it. Cloud platform clients are the exception: their releases that depend on v13 ignore an `ApiKey` or `AuthToken` set through `WithOptions`.